How calls get routed in a Zoom Phone sub account is configured through several families of APIs: shared line groups, call queue members and policies, group call pickup objects, call handling settings and directory backup routing rules. Auto receptionists can be added and updated, their IVR read and changed, and one removed with Delete a non-primary auto receptionist. The file `classic-scopes.md` in the Zoom plugin of Anthropic's knowledge-work-plugins repository puts these routing APIs under the classic OAuth scope `phone:master`.